The job log at an architecture studio records every door-schedule spreadsheet assigned to an agent. Its developer wants each row to hold an identifier and a processing time, and wonders which request fields to fill in for them.

Neither value is supplied by the client. In Claude Managed Agents (beta), a graded task is an outcome, sent as a `user.define_outcome` event with `description`, `rubric` and an optional `max_iterations`. The server echoes that event back on the session's stream with two values it assigns: `outcome_id` and `processed_at`.

The log can read both from the echoed event, available through `sessions.events.stream`. The `outcome_id` is also useful afterwards, since the grader's events `span.outcome_evaluation_start`, `span.outcome_evaluation_ongoing` and `span.outcome_evaluation_end` carry it, which lets the log match grading activity to the right row.